To start a voice call while working in a Claude Code session on your phone, check the message box of the Claude mobile app (iOS or Android) when nothing is typed in it. Beside the microphone there may be another control, the voice button, and tapping it starts the call. This method applies only if the voice button appears there for you.